**`POST /v1/tunnels/{id}/archive`**

This Tunnels API endpoint archives a tunnel in MCP Tunnels, the private beta feature that connects Claude to MCP servers in a private network. Generate a fresh API token before calling it, and revoke that token once the call is finished.

```shell
read -rs API_TOKEN && export API_TOKEN

curl -X POST "https://api.anthropic.com/v1/tunnels/${TUNNEL_ID}/archive" \
  -H "Authorization: Bearer $API_TOKEN" \
  -H "anthropic-version: 2023-06-01" \
  -H "anthropic-beta: mcp-tunnels-2026-02-24"
```

`TUNNEL_ID` holds the ID of the tunnel being archived.